**Hooks in Claude Code: what versions 2.1.139 to 2.1.142 changed**

In Claude Code, Anthropic's terminal coding agent, a hook is an action configured for an event such as `PostToolUse` or `SessionStart`. Hooks can be command-type, prompt-type or agent-type. Three releases refined how they are launched, what they return and where each type is accepted.

*Launching without a shell.* Version 2.1.139 introduced the `args: string[]` field, known as exec form. A hook written this way spawns its command directly, with no shell involved, so path placeholders never need quoting.

*Continuing after a rejection.* Also in 2.1.139, `PostToolUse` hooks gained the `continueOnBlock` config option. Setting it to `true` passes the hook's rejection reason back to Claude and lets the turn continue.

*Reaching the terminal.* Version 2.1.141 added a `terminalSequence` field to hook JSON output. Through it a hook can emit desktop notifications, window titles and bells even though it has no controlling terminal.

*Choosing the right type.* From 2.1.142, configuring a prompt- or agent-type hook for `SessionStart`, `Setup` or `SubagentStart` produces a clear error that says "use a command-type hook instead".

*A shared variable.* Hooks receive `CLAUDE_PROJECT_DIR` in their environment, and 2.1.139 extended the same variable to MCP stdio servers so that the two match. Plugin configs can reference it in commands as `${CLAUDE_PROJECT_DIR}`. That release also changed how MCP connections recover: `/mcp` Reconnect picks up edits to `.mcp.json` without a restart and reports the HTTP status and URL when reconnecting fails.